Late on a Friday, Lena, who supports internal tools at a publishing house, sees her Zoom chat integration rejected with "invalid access token". A teammate edited the app's permissions earlier that week, and she needs a short list of places to look.

The team-chat API reference in the Zoom plugin, a partner-built Claude plugin in Anthropic's knowledge-work-plugins repository, covers the Team Chat API and the Chatbot API and names three checks for this error. The first is the app type, meaning General App OAuth versus other types. The second is the scopes, the permissions that the app requests. The third is whether the user re-consented after scope changes.

Lena confirms which type of app was created and reviews its scopes. Because the scopes changed that week, the third check applies directly to her case, so she finds out whether the user gave consent again after the edit.